The claude-tag-data-viz graphing skill, which has Claude compose charts from tabular data, sets defaults for bar width and bar order. Width is capped when there are few categories: "Two bars should not fill the canvas edge to edge." Categorical bars are ranked by value, unless the categories have a natural order. Like the skill's other chart rules, these are defaults that give way when the data argues for something else.